**Q: I assume that if Claude writes me a training program, I'd have to copy it into Hevy by hand. Is that right?**

No. With Hevy in Claude, you can ask Claude to build workout routines and training programs and save them directly to your account in Hevy, the mobile app for tracking gym workouts. The Hevy plugin is listed in the Claude marketplace at claude.com/marketplace/plugins/hevy, where the page has an "Add to Claude" option. An example request from the listing is "Build me a 4-day split to get jacked this summer in Hevy". Among the plugin's tools are `create_hevy_plan` and `create_hevy_routine`.